On call for a mapping startup, Kwame sees that a request succeeded, yet he suspects the files from S3 never reached the working environment. He needs to know where such a failure shows up.

In the beta Bedrock API, covered in the Claude Platform docs, he looks for `session.error` events. In a session that has an `s3_mount` or `s3_object` resource, these events report a failed mount or copy, or a `working_directory` that cannot be created. They can report other causes too, so he should not assume every one concerns S3.

The response alone can hide the problem, because in such sessions Send Events, and Create Session with `initial_events`, do not wait for the sandbox. Kwame can read the session's events here:

```
GET /anthropic/v1/sessions/{session_id}/events
```